The Padlet connector for Claude offers two ways to freeze a padlet, one of Padlet's collaborative boards. A user can schedule an automation, with a timed freeze being the example given in the connector's Claude marketplace listing. A user can also freeze or unfreeze a board on demand. The connector's tools include `create_automation` and `freeze_padlet`.